The tax-season-organizer skill in Anthropic's small-business plugin tells Claude to list, in every output, the items that its quarterly tax estimate does not include, such as the home office deduction, vehicle deductions and retirement contributions. Claude is also to flag them so that the accountant applies them. The skill's reason is that these exclusions can meaningfully reduce the final tax number.